Snow reports on a ski resort's website come from Claude, and no two mornings look alike. One day the lifts come first, the next day the weather does, and the wording of trail conditions keeps shifting.

Anthropic names four prompting techniques for more consistent Claude output, and the developer can work through them:

1. Specify the exact format, using JSON, XML or a custom template.
2. Prefill the response, which means writing the start of the `Assistant` turn yourself.
3. Constrain with examples of the output you want, which is more effective than abstract instructions.
4. Ground answers in retrieval.

The second technique has a limit. Prefilling is not supported on Claude 4.6 and later models or on Claude Mythos Preview, where structured outputs (on models that support it) or system prompt instructions replace it. If the resort later needs JSON that follows a schema, structured outputs is the feature to use.